A fleet incident for local Model Context Protocol (MCP) servers happens when a widely used server, or the SDK inside it, turns out to be vulnerable. The response has four parts. The organization finds every instance through its inventory of client configurations, blocks the server's egress (outbound network traffic) at the proxy or firewall while it responds, rotates every credential that those configurations passed to the server, and pushes the fixed, pinned version through its approved channel. Administrators should plan these steps ahead of time.